# Welcome note for a developer joining an AWS-billed Claude team

Hi Priya,

Our team reaches Claude through Claude Platform on AWS. The API endpoints match the first-party Claude API that you used at your last job, but a few habits will not transfer.

**Getting access.** Nobody can add you to a workspace as a member, because adding or removing users on individual workspaces is not available here. Access comes from AWS IAM policies written against the workspace ARN. Organization membership is also handled in AWS IAM instead of the Admin API, parts of which the platform does not currently offer.

**Authenticating.** Your code signs requests with SigV4 or sends an API key. OAuth is unsupported. The same two options apply to our self-hosted Claude Managed Agents workers, which use AWS IAM (SigV4) or a key generated in the AWS Console. An environment key from the Claude Console will not work with this endpoint.

**Using Claude Code.** Your usage is reported in the general usage view, with no dedicated screen. The Claude Code workspace with automatic rate limits is not available, and neither is the Claude Code Analytics API.

**Beta features.** Beta features pass through with the standard `anthropic-beta` header, with exceptions. Linked billing, workload authorization grants and signing in with Claude are all betas that Claude Platform on AWS currently lacks. You mentioned wanting a sign-in option for the demo app: to support signing in with Claude, that app has to be created in an organization on the first-party Claude API.

See you Monday,
Tomás